The claude-tag-oncall plugin for @Claude in Slack benefits from both error tracking and paging connections. Error tracking (Sentry) unlocks new issues first seen in the time window, top regressions per service, and stack traces for following one failing request. Paging and incident tools (PagerDuty, Opsgenie, incident.io) unlock who is oncall and the exact shift window, whether an alert is a repeat and how past occurrences resolved, and page counts and ack/resolve times for the rotation handoff.